**Confirming a custom tool call before running it**

Some custom tool calls from a Managed Agents agent on Amazon Bedrock need an answer from the client before anything runs. That answer is `user.tool_confirmation`, which names the event id. Running the tool and sending `user.custom_tool_result` under that same id follow only if the client allowed the call. For a `tools.custom` entry of the Anthropic Terraform provider's `anthropic_beta_bedrock_agent` resource, this order applies when the server's permission decision is ask.